Two practices improve drafts from Claude Cowork in tasks such as writing decision log entries. The first is adding an example to match: drop an example you like into the working folder, and Claude matches your structure and voice. The second is asking Claude to flag uncertainty: add "flag anything you're not confident about" to the prompt, and you know where to look first when you review the draft.